An investigative reporter's data colleague wants to know the full route from a folder of articles to answers like "who sat on boards with this person's partners". The Claude Cookbook guide "Knowledge graph construction with Claude" lays out a Python pipeline in four steps. First, structured outputs, which make Claude's reply match a schema you define, pull typed entities and subject–predicate–object triples out of each text. Second, Claude-driven entity resolution collapses variant spellings and names into one canonical node, taking the place of brittle string-similarity heuristics. Third, the entities and relations are assembled into an in-memory graph. Fourth, a multi-hop question is answered by serializing the relevant subgraph and sending it back to Claude. Extraction runs on `claude-haiku-5-5`, while resolution and summarization run on `claude-sonnet-5-5`.